**Seeing which Claude Code plugins are installed**

Someone who wants to check which plugins a Claude Code setup has, or to find only those that are switched on or switched off, can get the answer from one slash command. Since release 2.1.163 (June 4, 2026), that command has been `/plugin list`. Appending `--disabled` shows the plugins that are turned off, while `--enabled` shows the active ones.

```
/plugin list --disabled
```